**Workspace diff drivers and textconv in Claude Code diffs**

A workspace may configure git diff drivers or textconv, but three Claude Code views disregard that configuration and work from raw git blob content. This began on August 4, 2026, with Claude Code 2.1.222. The views affected were file-edit diffs in Claude Code on the web sessions, the Remote Control workspace diff and the `/diff` view.